The maker of a crossword-hint app wants two views of its Claude token use: a day-by-day trend to spot puzzle-release spikes, and a compact monthly table comparing models.

One endpoint of the Usage and Cost Analytics API produces both. The `group_by[]` parameter chooses how rows are split, and `time_bucket_width` decides whether they are also split by time. For daily rows:

```
GET /v1/organizations/analytics/usage?group_by[]=model&time_bucket_width=1d&starting_at=<UTC midnight>&ending_at=<UTC midnight>&limit=1000
```

Removing `time_bucket_width=1d` from that request returns one row per model for the whole range, which is the monthly table.

Besides `model`, the grouping dimensions include `api_key_id`, `workspace_id`, `service_tier` and `context_window`. For a Claude Enterprise organization, the splits by API key, workspace and service tier aren't available.